**Can an MCP tool result contain a picture?**

*I assumed MCP results in the Claude Messages API were text only, so I've been stripping images out when I replay the conversation. Was that necessary?*

No. In the Claude beta Messages API, the `content` of an `mcp_tool_result` block is either a plain string or an array that can hold text blocks and image blocks. The image block exists for this case: it carries an image from an MCP tool's result, sent back from an earlier response.

Each image block has `type: "image"` and a `source`, which holds the image's media type and base64 data. You can also include an optional `transformations` field, which configures the transformations that the server applies to the image before the model observes it.